**When calling tools from code costs about 8 percent more**

Workflows that make just one or two tool calls per turn, one after another, gain nothing from moving those calls into a script. τ²-bench has that shape across its airline, retail and telecom domains. In Anthropic's internal evaluation there, run on an unnamed production Claude model, scores were unchanged while cost went up by about 8 percent. The feature under test was programmatic tool calling on the Claude API, which lets Claude invoke tools from code and relies on the code execution tool at version `code_execution_20260120` or later.